**Where a task workspace is available away from the desk**

Dmitri manages a restaurant and wants Claude to work through his supplier payments and bank files. He is at his office computer only in the mornings. The rest of the day he has a phone, or a browser on the machine at the host stand. He wonders whether the work is tied to one device.

The product he needs is Cowork, a workspace in Claude. Cowork is available in the Claude Desktop app. It is also available on web and mobile, where it runs through remote sessions.

One condition matters before he plans his day around the phone: he should check whether remote sessions are available for his plan. For the mornings, he can download Claude Desktop on the office computer and start a Cowork session there.